**An extra round-trip per new model on Amazon Bedrock**

In some Amazon Bedrock deployments, every new model costs Claude Code one additional round-trip even though the requests go through. The pattern shows up mostly where authentication uses `AWS_BEARER_TOKEN_BEDROCK`, whose policy usually allows less than a full IAM role does. Claude Code can't look up the foundation model behind an application inference profile ARN, so it makes a single automatic retry using the alternate request shape. To avoid the retry, add the missing permission, `bedrock:GetInferenceProfile`, to the token's policy.